Retrieval Augmented Generation (RAG) is not always necessary for document questions with Claude. Sometimes the simple approach of putting everything into one prompt works fine, while in other cases RAG becomes essential for making a system practical and performant. The decision rests on analyzing whether the technical overhead of implementing chunking, search and retrieval makes sense for the particular application.